No single figure gives the price of a prompt cache read across Claude models. A read costs 10% of the base input price on Claude Sonnet 5, 5% on Claude Sonnet 5.6, and 2.5% on Claude Fable 5.2. A developer who needs the caching rate for a particular model will find it at https://platform.claude.com/docs/en/about-claude/pricing, the Pricing page that serves as the full Claude Platform price list.